**A handy helper found by reading the package's files**

Browsing the installed files of the Claude library, a developer on a community-garden planner spots an exported helper that appears in no guide or reference. It would save her twenty lines, and she assumes it will stay put until the next major release.

The Anthropic TypeScript SDK (`@anthropic-ai/sdk`) does not promise that. Backward compatibility is taken seriously so that upgrades go smoothly, and the package generally follows SemVer (semantic versioning). Still, a minor version may alter library internals that are technically public but are neither intended nor documented for external use, and her helper fits that description. Minor versions may also include breaking changes that are not expected to affect the vast majority of users in practice, along with changes limited to static types. She writes the twenty lines herself and keeps the planner on documented methods such as `client.messages.create()`.